**Immediate and refused deletes of an EFS bucket record**

An Admin API request to remove Anthropic's record of your Amazon S3 bucket from Enterprise Frontier Safeguards (EFS), a Claude Platform beta, gets refused when the bucket's status is `active`. It also gets refused as long as your organization's policy names the bucket, and taking the bucket out of the policy clears that obstacle. With no policy listing in the way, removal happens immediately for a bucket whose status is `available` or `pending_configuration`. The record that these rules govern is the bucket's External Storage.